**Q: We locked down our web app so customers can't steer Claude. We also expose our own API for integrations, without those restrictions. Does that affect whether we're non-promptable?**

It can. When the web app enforces a limit and your API doesn't, the offering might still count as promptable, because customers have a path to Claude that bypasses the restriction.

Such a path is a workaround: any other way of reaching Claude that skips your limit. Searching for workarounds is one of the guardrails that keep a non-promptable offering's limits effective. Go through each way customers can get to Claude, your API included, and confirm the limit applies there. Where you find a gap and can't close it promptly, handle the offering as promptable.